`environment.created`, `environment.updated`, `environment.archived` and `environment.deleted` are the Claude Managed Agents webhook types for environments. `environment.created` reports a new environment. `environment.updated` requires at least one changed field, so a no-op update emits nothing. `environment.archived` fires on archival, but re-archiving an already-archived environment emits nothing. `environment.deleted` fires on deletion, including the deletion of an environment that was already archived.